In a company with services in several languages, a move from Amazon Bedrock to Claude Platform on AWS changes some dependencies and leaves others alone. A Java service adopts `com.anthropic:anthropic-java-aws`, a C# service `Anthropic.Aws`, and a Rust service `anthropic --features aws`. Go code imports `github.com/anthropics/anthropic-sdk-go/v2/aws`, and TypeScript code installs `@anthropic-ai/aws-sdk`. Ruby stays on `anthropic` and PHP stays on `anthropic-ai/sdk`. In each language, the client for this platform is a beta.